**Q: When I override the base URL on the standard Anthropic SDK client for Bedrock, I paste the full endpoint ending in `/v1/messages`, right?**

Stop one level earlier. For Amazon Bedrock's `bedrock-mantle` endpoint, the base URL is `https://bedrock-mantle.{region}.api.aws/anthropic`, with no `/v1/messages` on the end. Your Bedrock bearer token goes where the API key normally would. In Python, with the token held in `bearer_token`:

```python
from anthropic import Anthropic

client = Anthropic(
    base_url="https://bedrock-mantle.us-east-1.api.aws/anthropic",
    api_key=bearer_token,
)
```

Ruby uses the same two names, `base_url` and `api_key`. TypeScript spells them `baseURL` and `apiKey`, while PHP's `Anthropic\Client` takes `baseUrl` and `apiKey`. Bearer-token authentication is all that this setup supports. It cannot sign requests with SigV4.